When a representative goes on leave, a regional manager needs that person's accounts handed to a colleague and knows only the colleague's email address. HubSpot's Owners API, covered in the API reference of the HubSpot plugin in anthropics/claude-tag-plugins, finds the value needed. Owners are the users who can own records.

The list call accepts `email`, `limit`, `after` and `archived`, so the address can be passed in `email`. A second call returns one owner:

```
GET /crm/v3/owners
GET /crm/v3/owners/{id}
```

For the single lookup, the `idProperty` parameter is `id` by default and can be set to `userId`.

The two identifiers are not interchangeable when reassigning records. The owner `id`, not the `userId`, is the value written into each account's `hubspot_owner_id` property.